**How to configure a Claude Opus 5.6 request for agentic coding on the Claude API**

Agentic coding means the model works through a programming task over long turns with tools. Four choices prepare a Claude Opus 5.6 request for it.

1. Begin with `medium` effort. Effort is the main control over how much Claude Opus 5.6 thinks, and `medium` is its default. The field is `output_config.effort`; the Java and PHP SDKs spell it `outputConfig.effort`, and the C# and Go SDKs spell it `OutputConfig.Effort`.

2. Set `max_tokens` to 128,000. In Java and PHP the name is `maxTokens`, and in C# and Go it is `MaxTokens`. Thinking is counted against this limit even when the thinking isn't returned to you, so a smaller number can end a long turn early.

3. Stream the response.

4. If the user should see a plan before any tool runs, ask for one. Claude Opus 5.6 can begin calling tools without first saying what it intends to do, and this system prompt text addresses that:

```text
Before you start, tell the user in a sentence or two what you plan to do. While you work, give the user a short update alongside your next tool call whenever you start a major new part of the work, change your plan, or launch something slow.
```

The fields from the first two steps look like this in the request body:

```json
{
  "max_tokens": 128000,
  "output_config": {"effort": "medium"}
}
```

Agents that run long commands or tests may also find that the prompt cache expires while they wait. When that happens with Claude Opus 5.6, use the 1-hour prompt cache.